# Worked example: a pull request security review with Claude Code

The goal is a script that takes a pull request number and returns a security review from Claude Code running non-interactively with `claude -p`.

**Step 1: write the script.** Save the following as `review.sh`:

```bash
gh pr diff "$1" | claude -p \
  --append-system-prompt "You are a security engineer. Review for vulnerabilities." \
  --output-format json
```

The diff from `gh pr diff` is piped to Claude. `"$1"` is the shell's placeholder for the first command-line argument.

**Step 2: run it.**

```bash
bash review.sh 123
```

The shell substitutes `123` for `"$1"`, and the script fetches the diff for PR 123. Because of `--output-format json`, Claude Code prints the review as JSON, and the review text sits in the `result` field.

**Step 3: confirm the prompt flag is the right one.** `--append-system-prompt` adds the security engineer instruction while keeping Claude Code's default behavior. The alternative, `--system-prompt`, replaces the default prompt entirely, and a run with a replaced prompt also begins without the git status snapshot.

**Step 4: lock it down for CI.** If the script moves into a pipeline where calls shouldn't prompt, add `--permission-mode dontAsk`. In this permission mode Claude Code denies each call that would have prompted, though an installed mod can still approve some of them. Should you also add `--allowedTools` entries, most of the calls they cover keep running, but some are denied regardless.